A garden centre's server exposes two files called `table_a.csv` and `table_b.csv`. One holds frost dates and the other holds supplier prices, but nothing in the file names says so. Marcus has been pasting an explanation into the chat by hand each time he uses them.

The Model Context Protocol (MCP) gives that explanation a proper home. In the 2026-07-28 schema, each `Resource`, meaning a known item the server can read, accepts an optional `description` string that states what the resource represents. Clients can use it to improve the LLM's understanding of the available resources, so it acts like a "hint" to the model.

```json
{
  "uri": "file:///garden/table_a.csv",
  "name": "table_a.csv",
  "description": "Average first and last frost dates by postcode"
}
```

Marcus writes one such sentence per file in the server, where any client can pick it up.